The frontmatter of `deployments/<name>.md` holds `schedule`, `async_tools` and the rest of the create body for a scheduled Claude Managed Agents deployment (beta), which `ant apply` syncs. The file names its agent and environment by path, except that a reused environment is given by its `env_...` ID in `environment_id`. Text in the Markdown body becomes a `user.message` kickoff, the message that starts the run. An Outcome kickoff is expressed differently: `initial_events` goes in the frontmatter and the body stays empty. A file uses one form or the other, never both.